**I put `https://sts.amazonaws.com` as the federation issuer, since STS issues the token. Exchanges fail.**

*This is for calling the Claude API from AWS with Workload Identity Federation. Isn't the issuer the same for every AWS customer?*

No, the STS issuer URL is unique to your AWS account and has the form `https://<uuid>.tokens.sts.global.api.aws`. The `issuer_url` that you register with Anthropic must match it exactly. A mismatch on the token's `iss` (issuer) claim is the most common AWS-side cause of a rejected STS token.

With outbound web identity federation enabled, copy the value from **Get Token Issuer URL** under **IAM > Account settings**, or retrieve it with Python and boto3:

```bash
python3 -c "import boto3; print(boto3.client('iam').get_outbound_web_identity_federation_info())"
```

Use that string as the `issuer_url`. If the exchange still returns `401`, the Claude Console's authentication history page shows the deny reason.